**Exporting a Claude Docs document as a Word file**

Word is the format in which Claude Docs documents became downloadable on October 8, 2026, as a beta capability. Chats from the unified Claude experience became retrievable on the same date, in beta for Claude Enterprise organizations, with the Compliance Access Key they already held. The interface for both is the Compliance API, and the unified chats arrive through its chat endpoints.